**Connection lifecycle of an SSE MCP server**

An SSE (Server-Sent Events) connection between Claude Code and a hosted MCP (Model Context Protocol) server has five stages in the plugin-dev mcp-integration reference:

1. Initialization: an HTTP connection is established to the URL.
2. Handshake: the MCP protocol is negotiated.
3. Streaming: the server sends events via SSE.
4. Requests: the client sends HTTP POST requests for tool calls.
5. Reconnection: a dropped connection is re-established automatically.